The maintainer of a coding tool merges sandbox options from an administrator's file, the user's settings and a repository's own config. She is deciding which options a cloned repository should be allowed to set.

If the tool uses Anthropic Sandbox Runtime (srt) on Linux, two options need more care than their names suggest. srt blocks sandboxed commands from creating user namespaces, because inside one a command could remove the read-only bind mounts that enforce write denies. `allowNestedUserNamespaces` turns that limit off directly. Setting `allowAllUnixSockets` and `enableWeakerNestedSandbox` together turns it off too: the first removes the seccomp helper, and the second rules out bubblewrap's `--disable-userns` fallback.

The srt README advises that an application taking options from several places should trust whoever may set those two options as far as whoever may set `allowNestedUserNamespaces`.